Does type-safe tool calling require one of the newest Claude models? It does not. An older model such as `claude-opus-4-5-20251101` or `claude-sonnet-4-6` supports it, as does `claude-mythos-5-2`, because availability on the Messages API extends to all models. The capability, which validates tool parameters so that functions get correctly typed arguments, is strict tool use, requested by adding `strict: true` to a tool definition.